**`sustained_failure`**

`sustained_failure` is a `state.reason` type on a disabled Claude API telemetry destination, an OpenTelemetry endpoint that receives an organization's spans. The API sets it after deliveries have failed, with no successful delivery in between, for longer than a threshold. Anthropic configures that threshold, and it isn't part of the API contract. There is one exception: if the most recent failed delivery failed with an invalid address, the reason is `invalid_address` instead.